Only one kind of document in the anthropics/single-agent-loop-kit repository may name a model id: a record of a run (an example's results and its write-up), which states the public model id its numbers came from. Everywhere else in the code and docs, both model ids and prices are barred. They are supplied from outside instead, with `KIT_MODEL` providing the model and arguments to `compare.py` providing the prices. This policy is one of the rules for changes in the CLAUDE.md of Anthropic's single agent loop kit.